A developer at a subtitle-translation service is about to add a cost estimator to the codebase and write a memo on trimming Claude API spend. He remembers roughly what his model costs and recalls reading how much caching saves.

Remembered rates and figures don't count as a basis for a cost audit, whichever model they concern. Two current Anthropic pages do. Pricing lists per-model rates and multipliers. Cost Optimization holds the current measured expectations and the recommendation for which model to start on.

He fetches both together, before the first dollar amount, multiplier or published figure lands in either the memo or the estimator's code. Per-model figures change with each model release, which is why timing matters. Anthropic's measured expectations are directional rather than guarantees, so he still validates each change against the service's own eval.